"What stops someone from rebuilding this?" an advisor asks Marisol, whose startup makes software for veterinary clinics. She needs a better reply than being first. Anthropic's Founder's Playbook, its guide to building an AI-native startup, says the goal at the Scale stage, when a company grows from thousands of users to millions, should be a defensible moat, meaning an advantage that is hard to replicate. The guide says this moat comes from accumulated depth with three origins: the expertise built into the product, the product's depth of integration with the other tools and platforms users rely on, and proprietary system data and workflows. According to the guide, founders who have been building consistently in one direction, on consistent infrastructure, now have something hard to replicate. Marisol can build her reply around those three kinds of depth.